To bring a credential that already exists in a vault under Terraform management, supply both the identifier of its vault and the identifier of the credential, separated by `/`. The Anthropic Terraform provider accepts this combined ID when `terraform import` targets an `anthropic_beta_vault_credential` resource, as in this command for a resource named `example_beta_vault_credential`:

```shell
terraform import anthropic_beta_vault_credential.example_beta_vault_credential '<vault_id>/<credential_id>'
```